Harness failures in a Claude app eval need to be re-run on resume, which cannot happen if they fill a `(case, rep)` slot in `results.jsonl`. They also accumulate: a case and repetition that fails twice across resumes is logged twice, and nothing is overwritten. A later success written to `results.jsonl` takes precedence over the logged errors. The append-only file suited to these failures is the errors sidecar, `errors.jsonl`.